Neither yes nor no is the accurate answer to whether a Bedrock application can count tokens for Claude Mythos 5.2 or Claude Fable 5.2. Amazon Bedrock offers token counting as a GA feature in general, yet it serves these models only on `bedrock-runtime`, and nobody has verified the feature for them in either direction. Token counting for the pair is therefore classed as unconfirmed, which differs from both supported and not supported.